Two franchise groups license the same C# menu-translation tool for their restaurants. One group accesses Claude on Vertex and the other on Foundry. The tool's maintainer has started sketching hand-written HTTP wrappers for both platforms.

Those wrappers are unnecessary, because the Anthropic C# SDK offers a platform client for each. For Vertex, the class is `AnthropicVertexClient` in the namespace `Anthropic.Vertex`. For Foundry, it is `AnthropicFoundryClient` in `Anthropic.Foundry`.

Both are distributed as separate NuGet packages. A build that serves both franchise groups installs the two packages, while a build for a single group installs only the one for its platform.

```csharp
using Anthropic.Vertex;  // AnthropicVertexClient
using Anthropic.Foundry; // AnthropicFoundryClient
```

Neither class is part of the `Anthropic` namespace, which holds `AnthropicClient` and the top-level options.